**I've run plenty of closes in Zoho Books. Without the connector, I figure the uncategorised transaction count just falls out of the three exports Claude asks for. Correct?**

Not according to the month-end-prep skill in Anthropic's small-business plugin. Its Zoho Books reference says that when Zoho Books is not connected, the uncategorised count, meaning bank-feed lines the owner has not yet coded, comes from the Banking screen in Zoho Books. Claude has two permitted options. It can ask you for the count as a fourth item alongside the Profit and Loss report, the Account Transactions report and the bank statement, or it can state in the close packet that the count was not available.